A memory store can be either archived or deleted through the Anthropic Go SDK's beta API. For archiving, the request is POST /v1/memory_stores/{memory_store_id}/archive, made by `client.Beta.MemoryStores.Archive` with `anthropic.BetaMemoryStoreArchiveParams`. For deletion, the request is DELETE /v1/memory_stores/{memory_store_id} and the result is `*anthropic.BetaManagedAgentsDeletedMemoryStore`, which comes from `client.Beta.MemoryStores.Delete` called with `anthropic.BetaMemoryStoreDeleteParams`.

```go
// archiveBody is an anthropic.BetaMemoryStoreArchiveParams
archived, err := client.Beta.MemoryStores.Archive(ctx, memoryStoreID, archiveBody)

// deleteBody is an anthropic.BetaMemoryStoreDeleteParams
deleted, err := client.Beta.MemoryStores.Delete(ctx, memoryStoreID, deleteBody)
```